**When a computer ignores an owner's Claude Desktop setting**

Suppose an Enterprise owner turns off "Auto-updates" in Organization settings > Capabilities (beta, Claude Desktop 4.29.0 or later), yet one managed computer doesn't follow that choice. A policy deployed to that machine can explain it. For any of these controls, a machine whose policy sets the corresponding key follows the policy instead, whether it is tighter or looser than the organization's choice. In the case of "Auto-updates", setting the forced-restart key `autoUpdaterEnforcementHours` is also enough for the computer's policy to win.